**`thinking: {type: "enabled"}` plus `tool_choice` type `any`. Allowed?**

No, that combination returns an error in the Claude API. `thinking: {type: "enabled"}` is manual extended thinking, and it can't be paired with either forcing type of `tool_choice`: `any`, where Claude must call a tool of its choosing, or `tool`, where Claude must call the tool you name.

Adaptive thinking is the mode that works with both types, provided the model accepts forced tool use at all, as Claude Opus 5 does. On Claude Fable 5.2 and 5.1, Claude Mythos 5.2 and 5.1, Claude Opus 5.6 and 5.5, and Claude Sonnet 5.6 and 5.5, both types return a 400 error whatever the thinking setting.